User interviews are the first of six research methods listed in the user-research skill of Anthropic's Design plugin, found in the knowledge-work-plugins repository. According to the skill, they are best for a deep understanding of needs and motivations. It gives interviews a sample size of 5-8 participants and a time of 2-4 weeks.